**Loading CLAUDE.md files from extra directories**

CLAUDE.md files located in additional directories became loadable in release 0.2.20 of the TypeScript Claude Agent SDK. Two settings had to work together. The directories were listed through the `additionalDirectories` option, but listing them was not enough for their CLAUDE.md files to load. The `env` option also had to carry the setting `CLAUDE_CODE_ADDITIONAL_DIRECTORIES_CLAUDE_MD=1`.